**Starter prompt for a first Claude artifact?**

Kevin Martin's article "How the Claude Code team uses Artifacts" (December 16, 2026) suggests this template for anyone who has never made one:

```
Make an artifact that shows [what you want to see].
```

Replace the bracketed part with a description of the thing you want displayed. An artifact is anything Claude makes for you, including documents, dashboards, prototypes and small interactive tools, so the description can point at any of those. Martin adds that once you have the first version, you can ask Claude for changes in plain language.